`workspace_id` in the `platform_federation_rule_created` activity is the tagged ID of the workspace that a newly created OIDC federation rule references, if one was set. The activity comes from the Claude API's compliance endpoint `GET /v1/compliance/activities`. The field may be set alongside the boolean `applies_to_all_workspaces`. In that combination `applies_to_all_workspaces` takes precedence, and the rule covers every workspace in the organization.